# Incident review: the plugin that vanished without a new upload

**Context.** This review concerns an organization-owned plugin managed through the Plugins API, which is available to Claude Enterprise organizations only (not Claude Console organizations or organizations with HIPAA readiness enabled). Content scanning, an organization setting in claude.ai, was on. Each version's scan result appears in its `content_scan` field.

**Timeline.**

1. A version of the plugin failed its content scan.
2. A member whose custom role can manage **Libraries** allowed that version in claude.ai. Organization owners hold the same ability.
3. The API began reporting the scan with `status` `completed`, `assessment` `warn`, and the `reason` from the failed scan.
4. The release team saw `warn` and made the version the served version, meaning the one members get. The request succeeded, because the rules for `warn` applied.
5. Later, the version stopped being allowed. The API reported the verdict of the version's newest completed scan, which was `fail`, and members lost the plugin. No earlier version was served in its place.

**Why the team missed it.** No field in the response marks a scan as allowed. A `warn` has two possible origins, an ordinary warning or a failure that someone allowed, and nothing the API returns tells them apart. The reverse check does not help either: allowing a version that already reads `warn` leaves its `content_scan` as it was.

**What else would have withheld it.** A newest completed verdict of `unknown` has the same effect as `fail` on a served version that is no longer allowed.

**Actions.** The team now logs `reason` whenever a promoted version reads `warn`, and asks the owners and Libraries managers whether they allowed it. When members report a missing plugin, the first check is the served version's current `content_scan`.